A school-bus operator's log pipeline loops over five credentials, one for each depot's organization in its Claude Enterprise tenant, and merges the events afterward. The developer would prefer a single credential.

In Claude Enterprise, one parent organization centralizes identity, SSO and SCIM, and the workload organizations beneath it are its linked organizations. The Compliance API's Activity Feed (`GET /v1/compliance/activities`) can cover them all at once. A Compliance Access Key that covers the parent organization and has `read:compliance_activities` reads events for the parent and every linked organization.

Such a key is created at admin.claude.com under Centralized Management; a key made in claude.ai covers one organization. Since the pipeline only reads the Activity Feed, `read:compliance_activities` is the only scope to select. Coverage and scopes are both set when the key is created.